**Q: Claude checks with me before it saves email drafts in my chats. So my new scheduled pipeline task will ask first too, right?**

Don't assume so. In connected tools such as your email or CRM, Claude asks for approval before an action like saving a draft or changing a record, depending on your permission setting. Scheduled tasks are handled separately: they have their own approval mode, and a new one may be set to act without asking. After you create the pipeline task, open it and check which mode it uses. Make the same check for every scheduled task you add, because the behavior you see in your chats doesn't tell you how a new task is set.